**Q: Building summary indexed retrieval with Claude in Python. Order of operations?**

Summarize first, rank second. Step one has Claude produce a concise summary for every document in your corpus. Step two has Claude rank how relevant each summary is to the user's query. This advanced retrieval-augmented generation (RAG) approach uses less context than traditional RAG. The sketch below uses `claude-opus-5-6` with illustrative prompts, and `client` is your Claude API Python SDK client.

```python
def ask(client, prompt):
    response = client.messages.create(
        model="claude-opus-5-6",
        max_tokens=16000,
        messages=[{"role": "user", "content": prompt}],
    )
    return next(block.text for block in response.content if block.type == "text")


def rank_documents(client, documents, query):
    # Step 1: one concise summary per document
    summaries = [ask(client, f"Summarize concisely:\n{doc}") for doc in documents]

    # Step 2: rank the summaries against the query
    numbered = "\n".join(f"{i}: {s}" for i, s in enumerate(summaries))
    return ask(
        client,
        f"Rank these summaries by relevance to the query.\nQuery: {query}\n{numbered}",
    )
```